**Q: We're about to connect a new Slack workspace to Claude Tag. Will it stay pinned to whatever model is the default on the day we connect? And did anything change in how replies look?**

It will not stay pinned. The Claude Code 2.1.282 changelog changed Claude Tag so that newly connected Slack workspaces follow the current default model instead of keeping whichever model was the default when they were connected. The change is stated for newly connected workspaces, which covers yours.

Replies changed as well. The bordered cards Claude uses in Slack replies for plans, tables and details now render wide by default instead of at a narrow width.